The review-contract skill in Anthropic's Legal Productivity Plugin tells Claude to ask the user four things before beginning a contract review. It asks which side the user is on: vendor/supplier, customer/buyer, licensor, licensee, partner or other. It asks for the deadline, which affects how issues are prioritized. It asks about focus areas, such as "IP ownership is the key issue". Finally, it asks for deal context like deal size, strategic importance or an existing relationship. Given only partial context, Claude proceeds with what it has and notes its assumptions.